**Finance wants an alert when we hit the monthly spend cap, not whenever we're throttled. Does the Claude Messages API response give me a field for that?**

Yes, read `error.details.error_code`. An error's `type` can stand for more than one cause, so certain Claude API errors carry this extra code to name the exact one. A rate limit and the monthly spend cap both produce a 429 `rate_limit_error`, but on the Messages API only the spend-cap version includes the code:

```json
{
  "type": "error",
  "error": {
    "type": "rate_limit_error",
    "message": "You have reached your API usage limits: ...",
    "details": { "error_code": "enforced_spend_limit_reached" }
  },
  "request_id": "req_018EeWyXxfu5pfWkrYcMdjWG"
}
```

Trigger the alert on `enforced_spend_limit_reached`. It won't cover everything: other APIs, Claude Managed Agents among them, send the spend-cap 429 with no code attached.